An engineer inherits a fitness-class app from a colleague who left. The video screens talk about "meetings" everywhere, and she cannot tell which Zoom product the code was built on.

That question is the first check in the Zoom plugin's Video SDK React Native preflight runbook (anthropics/knowledge-work-plugins repository), headed "Confirm Integration Surface". The runbook applies to a Video SDK custom session flow for React Native, so she should confirm that the app is one and is not a Meeting SDK integration. Next she verifies that the UI and state are driven by session events rather than by meeting semantics.

A third item concerns wrapper platforms, where JavaScript code sits over a native SDK. The runbook says these require JS/native bridge synchronization checks, meaning checks that the two sides stay in step.